Typed fields in the Anthropic Go SDK follow the documented Claude API, so an undocumented response property needs a different route: read it as raw JSON in string form. The starting point is the response struct you already hold, such as the `message` that `client.Messages.New()` returns. From there, a single property is read by calling `Raw()` on an entry under `message.JSON`, and the complete response by calling `message.RawJSON()`.

```go
fmt.Println(message.JSON.ExtraFields["my_field"].Raw())
fmt.Println(message.RawJSON())
```